A developer building a maths practice site in Ruby wants to print Claude's reasoning and its final answer under separate labels. She had planned to split one long string with a regular expression.

The Claude API already returns the two as different content blocks. In the Anthropic Ruby SDK, adaptive thinking is requested with `thinking: { type: "adaptive" }`, and the reply is read by switching on `block.type`, a Symbol:

```ruby
message = client.messages.create(
  model: :"claude-opus-5-6",
  max_tokens: 16000,
  thinking: { type: "adaptive" },
  messages: [{ role: "user", content: "Solve: 27 * 453" }]
)

message.content.each do |block|
  case block.type
  when :thinking then puts "Thinking: #{block.thinking}"
  when :text then puts "Response: #{block.text}"
  end
end
```

A `:thinking` block exposes `block.thinking`, while a `:text` block exposes `block.text`. On Claude Opus 5.6, used here, thinking is always on, so omitting the argument is equivalent.